**`format` and `enum` as value constraints in strict tools**

`format` and `enum` let the `input_schema` of a strict Claude API tool restrict values, beyond naming types. `"format": "date"` suits fields like `check_in` or `departure_date`, and an integer `enum` limits a field to the listed numbers. In Python SDK tool definitions with `"strict": True`, the properties look like this:

```python
"properties": {
    "check_in": {"type": "string", "format": "date"},
    "guests": {"type": "integer", "enum": [1, 2, 3, 4]},
},
```

The input follows the schema when the stop reason is `tool_use`. Only a subset of JSON Schema is supported.